The Speko plugin lets Claude convert an existing config into a Speko draft. Its Claude marketplace listing names four kinds of config that Claude can take as the starting point: Vapi, Retell, LiveKit and Pipecat. The result of the conversion is described as a draft on Speko, the voice AI platform for agents that make and take phone calls.